Marta maintains a warehouse-inventory server built on the Model Context Protocol (MCP). The specification revision she targets is marked Current, so she assumes every message and field in it is safe to depend on for years.

That label can't tell her so. The MCP versioning guide's Draft, Current and Final states describe the editorial maturity of a whole revision. They say nothing about whether one message or field inside a Current revision is on its way out.

SEP-2596, the Specification Feature Lifecycle and Deprecation Policy (a Final Process proposal created 2026-04-17), exists for this gap. It gives individual features their own three states: Active, Deprecated and Removed. Marta should check the state of each feature she uses, separately from the revision's state. SEP-2596 is preserved as a historical record, so the current specification and its changelog hold the authoritative requirements.